**`was empty and no backup holds anything` in Claude Code**

This startup message from Claude Code v2.1.318 and later means the file it names was blank and none of that file's `.backup` copies holds anything, so Claude Code started with defaults for what the file holds:

```text
Claude configuration file at /home/user/.claude.json was empty and no backup holds anything: starting with defaults.
```

Set up again what you had configured there, for example by adding `user` and `local` scope MCP servers with `claude mcp add` from your terminal. Sign in again if asked. Your `settings.json` files and `.mcp.json` are separate files.